A sales operations engineer named Marcus has been asked to look over a plugin before his team starts using it. He opens the folder and wants to know what each top-level item is for.

The plugin is Brand Voice, built by Tribe AI for Claude Cowork, and its top level looks like this:

```
├── .claude-plugin/
│   └── plugin.json
├── .mcp.json
├── README.md
├── agents/
├── commands/
├── settings/
└── skills/
```

`.claude-plugin/plugin.json` is the plugin manifest. `.mcp.json` defines 7 MCP server connections, matching the seven connectors the README lists: Notion, Atlassian, Box, Microsoft 365, Figma, Gong and Granola. The `agents/` directory holds the agents that do autonomous work, `commands/` holds the slash command files, `settings/` holds the per-project settings template, and `skills/` holds the skills that orchestrate the workflows.